**Helpful error messages template: missing argument**

The "Helpful Error Messages" template appears in the documentation-patterns reference of the command-development skill in Anthropic's plugin-dev plugin. Its first check handles a Claude Code slash command called without a required argument. When `[ -z "$1" ]` is true, the message names the missing argument, gives a USAGE line and an EXAMPLE invocation, asks the user to try again and exits.

```markdown
if [ -z "$1" ]; then
  ❌ ERROR: Missing required argument

  The 'file-path' argument is required.

  USAGE:
    /validate [file-path]

  EXAMPLE:
    /validate src/app.js

  Try again with a file path.

  Exit.
fi
```